"You running the system" is the role that Claude Academy's AI Fluency for Scientists (beta) course assigns to routine work that repeats. The AI performs the whole workflow, and the scientist is not a step inside it. Instead, the scientist watches the results to see how well the workflow performs, and improves it by fixing the weakest step. Accountability for the work stays with the scientist.